**How to enable per-message effort on the Claude API in Python**

Suppose a long conversation runs at `high` effort and the next question is routine. Per-message effort, a Messages API beta, lowers the level from a later turn onward through a `system` message, without touching the top-level setting.

First, pick a supported model. On the Claude API these are Claude Haiku 5.5, Sonnet 5.5, Sonnet 5.6, Opus 5, Opus 5.5, Opus 5.6, Mythos 5.1, Fable 5.1, Mythos 5.2 and Fable 5.2.

Second, opt in to the beta. Features that are still experimental are reached through beta headers until they become standard, and this one needs `mid-conversation-output-config-2026-07-01`. With the Python SDK, pass it in `betas`.

Third, add a `system` message with empty `content` and the new level:

```python
client = anthropic.Anthropic()

response = client.beta.messages.create(
    model="claude-sonnet-5-6",
    max_tokens=4096,
    output_config={"effort": "high"},
    messages=[
        {"role": "user", "content": "Propose a caching strategy for a product catalog."},
        {"role": "assistant", "content": "Cache reads by product ID and invalidate on update."},
        {"role": "system", "content": [], "output_config": {"effort": "low"}},
        {"role": "user", "content": "Give that strategy a short title."},
    ],
    betas=["mid-conversation-output-config-2026-07-01"],
)
```

The top-level `output_config` still says `high`, and the `low` level begins at the final `user` turn.

The opt-in step looks different on Amazon Bedrock's InvokeModel API (`bedrock-runtime`). That API takes the beta value inside the request body, as an element of the `anthropic_beta` array, in place of a header. Its model list is also shorter than the Claude API's ten, so check the model before porting the call.